**How to attach an MCP App UI to an existing tool (JavaScript)**

An MCP App is interactive UI that an MCP server renders in a Claude conversation. These steps follow the MCP Apps quickstart, which starts from the `roll_dice` server of "Build your first MCP server for Claude". About 50 lines go into the same `server.mjs`, with no build tooling, and the result is a view that draws each die and offers a **Roll again** button.

**1. Install the MCP Apps SDK.** From the `mcp-quickstart` folder, run:

```bash
npm install @modelcontextprotocol/ext-apps@^1
npm ls --depth=0
```

The `^1` matters, because the `1.x` line is the one that pairs with the `1.x` release of `@modelcontextprotocol/sdk`. The second command confirms the install. The quickstart was verified with `@modelcontextprotocol/ext-apps@1.7.5`. This single package supplies both halves of the SDK: server helpers that attach UI metadata to tools and resources, and a small browser client that the UI loads to talk to the host.

**2. Import the server helpers.**

```js
import { registerAppTool, registerAppResource, RESOURCE_MIME_TYPE } from '@modelcontextprotocol/ext-apps/server';
```

The two functions wrap the MCP SDK's `registerTool` and `registerResource` and fill in the UI metadata.

**3. Name the UI resource.**

```js
const DICE_UI = 'ui://quickstart/dice';
```

**4. Link the tool.** Inside `buildServer()`, change `server.registerTool(` to `registerAppTool(server,`. Then make two additions. The tool's config gains this entry:

```js
_meta: { ui: { resourceUri: DICE_UI } },
```

The tool's result gains this object beside the existing `content`:

```js
structuredContent: { sides, count, rolls, total },
```

What remains is to write the HTML and serve it at `DICE_UI` with `registerAppResource`.